# Troubleshooting: Claude Code's PowerShell commands don't see hook variables

**Symptom.** A hook writes variables to the file named by `CLAUDE_ENV_FILE`, the path Claude Code provides for persisting environment variables. Bash commands see all of them, and PowerShell commands see none.

**Why the shells differ.** Every Bash command first executes the file as shell code, so anything Bash evaluates is fine there. PowerShell never executes it. Claude Code parses the assignments and copies them into the PowerShell command's environment.

**Check the version.** The copying requires Claude Code v2.1.296 or later.

**Check the log.** Run `claude --debug` and look for `Session environment is not all plain assignments`. One unsupported line blocks every variable for PowerShell. Typical culprits are a `source` command, the `$'...'` strings printed by `direnv export bash`, and this line, whose `$PATH` is unescaped:

```bash
export PATH="$PATH:./node_modules/.bin"
```

Inspect the output of every hook in the session, plus any script you pointed `CLAUDE_ENV_FILE` at before launch.

**What passes.** Blank lines, `#` comments, and a single assignment starting the line as `export NAME=value`, `declare -x NAME=value`, or `NAME=value` are accepted. The value must be one Bash would use exactly as written, built from any mix of:

- unquoted letters, digits, and `_ @ % + = : , . / -`
- single-quoted text
- double-quoted text with each `$`, backtick, or `"` backslash-escaped

**Other causes.** A sandboxed PowerShell command gets none of the variables. If only some are missing on Windows, look for `/` or `\` in their values: those variables are withheld because Git Bash and Windows write paths differently.